Mei leads a small team that makes a virtual book-club app in React Native on the Zoom Video SDK. While reviewing a junior developer's pull request, she finds call notifications subscribed to inside many components and never removed when someone exits. She wants a short rule to give him.

The partner-built Zoom plugin in Anthropic's knowledge-work-plugins repository sets out a three-step event handling pattern for React Native Video SDK apps:

1. Register listeners once, near the app or session root.
2. Map event payloads, the data each event carries, to typed state updates.
3. Keep cleanup code that removes listeners on unmount or leave.

Applied to the pull request, the scattered subscriptions move to one registration near the root, incoming payloads become typed state updates, and removal runs when the component unmounts or the user leaves the session.